**We send conversion events from both the browser and our server, and the numbers look off to me. Is there something in PaidSync.ai's Meta Ads plugin for Claude that digs into tracking?**

The skill you want is `meta-pixel-capi-check`, included in Meta Ads Skills by PaidSync.ai. It checks a Meta pixel and Conversions API setup. The check covers whether each key event is received, how browser counts compare with server counts, the deduplication keys, event match quality and Meta's own fixes. For mismatched numbers like yours, the browser-against-server comparison and the deduplication keys are the parts that bear most directly on the question.